**What fields does each compliance group have?**

*Mapping the Claude API's `/v1/compliance/groups` output to database columns. What's in a single group record?*

Each object in the `data` array of `GET /v1/compliance/groups` has seven fields: `id`, `created_at`, `description`, `name`, `roles`, `source_type` and `updated_at`. A complete example:

```json
{
  "id": "rbac_group_012rppKaSVsmTo6NqRDXQXNF",
  "created_at": "2025-03-12T18:22:41.123456Z",
  "description": "All members of the engineering organization",
  "name": "Engineering Team",
  "roles": [
    "rbac_role_01SGBg3kEnZrdsVR2QmyJbvD",
    "rbac_role_01HtCd4mFoAseWS3RnzKcwE7"
  ],
  "source_type": "scim",
  "updated_at": "2025-03-14T09:05:17.456789Z"
}
```

For your schema, `id`, `description`, `name` and `source_type` are strings. The `created_at` and `updated_at` timestamps are each a string or null, and `roles` is an array of role ID strings or null, so those three columns need to allow empty values.